**Q: I'm new to Claude Code. If I think of something while Claude is busy with a task, do I have to wait until it finishes to say it?**

No. Two early releases of Claude Code dealt with this. Version 0.2.75 let you press Enter to queue up additional messages while Claude is working. Version 0.2.108 went further and let you send messages to Claude while it works in order to steer it in real time. The changelog describes the first change as queuing and the second as steering, and both arrived before Claude Code became generally available in version 1.0.0.